# Decision Guide: Choosing a Claude for Healthcare Skill for Claims, Reviews and Documents

The Claude for Healthcare plugin (repository anthropics/healthcare) includes ten skills, which are procedures that Claude reads. This guide matches six of them to tasks.

**Do you have a body of Medicare/Medicaid claims to screen?** Choose fraud-detection. It looks for fraud, waste and abuse in the claims corpus. Its output is a set of investigation referrals, ranked and fully cited, meant for an SIU (special investigations unit) or program-integrity team.

**Are you a payer reviewing prior authorization requests?** The prior-auth skill automates payer review of prior authorization (PA) requests.

**Do you need diagnosis codes for a claim?** Use icd10-cm, which extracts billable ICD-10-CM diagnosis codes from a clinical note.

**Do you need procedure codes instead?** Turn to procedure-coding, which assigns CPT and HCPCS Level II codes from clinical documentation. Like icd10-cm, it works the way a professional coder builds the claim.

**Is your question spread over many contracts?** The contracts skill answers a question across a corpus of contract documents, with verified citations.

**Are you drafting a trial protocol?** For a medical device or a drug, clinical-trial-protocol generates the clinical trial protocol.

**Did none of these fit?** Four skills remain: clinical-note-extract, doc-extract, fhir and fhir-developer. Together with fraud-detection, prior-auth, icd10-cm, procedure-coding, contracts and clinical-trial-protocol, they complete the plugin's set of ten.